**`sshClientPath` with the `builtin` transport**

`sshClientPath` is the Claude Desktop key that points to a specific SSH client program, and `sshTransport` is the key that chooses the client on Windows devices. The two conflict in one case. When `sshTransport` is `builtin`, which selects Claude Desktop's built-in SSH client for every host, and `sshClientPath` starts with `%LOCALAPPDATA%\`, the administrator must remove `sshClientPath`. Leaving it in place makes SSH connections fail.